**Call intelligence at OpusClip: a two-session design in Claude Code**

Call intelligence is the core Claude Code workflow of OpusClip's B2B revenue team, as described in Anthropic's case study of the company. It took sales call review from manual coverage of 5–10% of calls to automated coverage of 100%, with a structured coaching brief generated for every conversation.

The weekly revenue report runs in two steps. In the first, a custom Zoom MCP server, which the team built with Claude Code, automatically pulls all external call transcripts. An MCP server is a connector through which Claude Code reaches an outside system. Claude Code then spawns subagents that work in parallel and distill each call into a structured summary.

A second session handles synthesis. It gathers the summaries together with data from HubSpot, Linear and internal call transcripts, and writes an eight-section executive brief. The brief contains coaching briefs per rep and sections tailored for product, marketing and GTM (go-to-market). From start to finish the process takes about 15 minutes.

Two supporting conditions shape the design. The first is connectivity: OpusClip's MCP servers link Claude Code to six systems, namely HubSpot, Mixpanel, Zoom, Linear, Clay and n8n. The second is the model. The case study reports that the move from Claude Opus 4.5 to Claude Opus 4.6 made a practical difference for OpusClip, because the larger context window, meaning the amount of material a session can hold at once, lets the team feed multiple call transcripts and data exports into a single session.